The CDN setup for Client View, the full-page meeting option of the Zoom Meeting SDK for Web, loads six script tags from `https://source.zoom.us/3.1.6/` in the Zoom plugin's Meeting SDK web reference. Five vendor libraries under `lib/vendor/` come first, and `zoom-meeting-3.1.6.min.js` comes last:

```html
<script src="https://source.zoom.us/3.1.6/lib/vendor/react.min.js"></script>
<script src="https://source.zoom.us/3.1.6/lib/vendor/react-dom.min.js"></script>
<script src="https://source.zoom.us/3.1.6/lib/vendor/redux.min.js"></script>
<script src="https://source.zoom.us/3.1.6/lib/vendor/redux-thunk.min.js"></script>
<script src="https://source.zoom.us/3.1.6/lib/vendor/lodash.min.js"></script>
<script src="https://source.zoom.us/3.1.6/zoom-meeting-3.1.6.min.js"></script>
```